A low-code workflow tool drives the network automation at a furniture retailer. Its generic web-request block asks the developer to type each header himself, and he wants it to fetch the ranges that are permitted to reach the company's Claude organization.

The call is `GET /v1/organizations/ip_allowlist`, one of the IP allowlist endpoints of the Claude Admin API. These endpoints are in beta, and every request to them, read or write, must carry two headers besides the credential: the `anthropic-version` header and this beta header:

```
anthropic-beta: admin-ip-allowlist-2026-10-22
```

In the workflow tool he adds both headers to each block, including any later block that sends `POST /v1/organizations/ip_allowlist`. If he moves the job to code, the Anthropic SDK and the `ant` CLI send the beta header for him. In the Python SDK, `client.beta.organization.ip_allowlist.retrieve()` needs no manual beta header.